An `input_required` response to `tools/call`, in Model Context Protocol (MCP) proposal SEP-2322, Multi Round-Trip Requests (created 2026-02-03), asks the client for more input before the tool call can complete. Its `id` matches the original call, here 2. This one holds a form-mode `elicitation/create` request under the key `github_login`, along with `requestState` for the client to pass back.

```json
{
  "jsonrpc": "2.0",
  "id": 2,
  "result": {
    "resultType": "input_required",
    "inputRequests": {
      "github_login": {
        "method": "elicitation/create",
        "params": {
          "mode": "form",
          "message": "Please provide your GitHub username",
          "requestedSchema": {
            "type": "object",
            "properties": {
              "name": {
                "type": "string"
              }
            },
            "required": ["name"]
          }
        }
      }
    },
    "requestState": "foo"
  }
}
```